Turning a finished design into software need not begin again from a screenshot: Claude Code picks up from the design work already done once it is handed over. The link runs the other way too. From an open Claude Code session, in the terminal or on desktop, a user can request a design directly, because Claude Design operates inside Claude Code. For creating, editing and syncing design projects, the command is `/design`.